Claude in Chrome extends Claude Cowork to browser-based tools. With it, Claude can drive web apps, so the multi-step work delegated in Cowork reaches tools that run in the browser. Cowork itself is Claude working directly with a person's files, folders, and apps, planning and executing a described task while the person steers.